Zero data retention (ZDR) does not cover scheduled deployments in Claude Managed Agents, the beta feature through which an agent starts sessions on a cron schedule. One exception exists: self-hosted Managed Agents under Legacy ZDR. The sessions involved are stateful resources, and a session's transcript persists until you delete it.